Bigdata.com in Claude lets users search their own private documents alongside the public corpus, meaning its body of news, filings and other financial content, and the private material is cited the same way. Its Claude marketplace listing also describes entity resolution, the matching of a mention to the entity it refers to, which maps names and tickers automatically, with no lookups.